**How to scope latency work on an Agent SDK or Managed Agents project**

An agent built on a framework such as the Claude Agent SDK or Managed Agents needs some groundwork before anyone changes a setting.

1. **List what your code controls.** The framework sets many latency levers itself, which leaves the application in charge of only some of them. Write down which ones are yours.

2. **Note the platform.** The levers on offer differ from one platform to another, so confirm that a lever is available where the project runs before planning around it.

3. **Time the entire task.** Time to finish, also called TTLT, is how long a single response takes to complete. With an agent, the wait worth reporting spans the whole job: each call in the loop and whatever happens between calls.

4. **Split the total into terms.** Wall-clock time breaks down approximately like this:

   > task time = calls × time to first token + output tokens ÷ output speed + everything else

   Time to first token is the delay before a response starts, and output speed is tokens per second from the first token to the last.

5. **Itemize the last term.** "Everything else" covers time spent outside the model. Look for tool execution, network time, queues, a compaction, a retry after a rate limit, and the application's own processing.

6. **Make sure quality can be checked.** A change counts as a win only when an eval shows that quality held and a measurement shows that the wait fell. If the project lacks an eval, run:

   ```
   /claude-api build-eval
   ```

   This command builds one. Until an eval exists, label timings "quality not checked" and treat changes as proposals.